# Case study: a product catalog resent on every request

An online store ran a shopping assistant on the Claude API through the Python SDK. Each request carried the same large catalog in the `system` prompt, and traffic was about to grow sharply.

The engineers measured first. Token counting reports a request's size before it is sent:

```python
count_response = client.messages.count_tokens(
    model="claude-opus-5-6",
    messages=messages,
    system=catalog_text,
)
print(count_response.input_tokens * 0.000004)  # $4 per 1M input tokens
```

In this example `input_tokens` came back as 15,000, which put the input estimate at $0.06 per request on `claude-opus-5-6`, or $6,000 for 100,000 requests.

Two changes followed. The assistant was now a high-volume production workload, the case that Sonnet is meant for, so it moved to `claude-sonnet-5-6` at $2.00 per 1M input tokens and $10.00 per 1M output tokens. The team also enabled prompt caching, which bills repeated context at a much lower rate after the first request. They chose automatic caching as the simplest option: a top-level `cache_control` argument tells the API to cache the last cacheable block.

```python
response = client.messages.create(
    model="claude-sonnet-5-6",
    max_tokens=16000,
    cache_control={"type": "ephemeral"},
    system=catalog_text,
    messages=messages,
)
```

The revised forecast kept two caveats. An initial request still pays full cost, and the reduction on later requests applies to the cached portion alone. The team also avoided carrying a discount figure over from another model, since cache reads are priced differently by model, and budgeted with the cache read price of `claude-sonnet-5-6`.